A `.skill` file packages a Claude Science pipeline for a lab on a Team or Enterprise plan. In the chat where you ran the analysis, ask Claude: "Package this RNA-seq pipeline as a .skill file for my lab. Include the scripts, package versions, and quality control thresholds. Leave out data and keys." Select **Save skill** on the file Claude sends, and test it in a new chat on a dataset you know well. Then open the skill's menu at claude.ai/customize/skills/yours, select **Share**, and add your teammates.